**Q: I'm new to the Zoom Video SDK for Linux. How does my code get hold of the actual frames from someone's camera?**

You write a delegate, which is a class whose methods the SDK calls, and subscribe it to that user's video pipe. According to the Zoom plugin's singleton-hierarchy guide, the class derives from `IZoomVideoSDKRawDataPipeDelegate`. Override `onRawDataFrameReceived(YUVRawDataI420* data)` to process YUV420 frames, and `onRawDataStatusChanged(RawDataStatus status)` to learn when video goes on or off. Pass a resolution and the delegate to `subscribe`; the guide uses 720P as its example. Calling `unSubscribe()` on the pipe stops the subscription.

```cpp
IZoomVideoSDKRawDataPipe* videoPipe = user->GetVideoPipe();

class VideoDelegate : public IZoomVideoSDKRawDataPipeDelegate {
    void onRawDataFrameReceived(YUVRawDataI420* data) override {
        // Process YUV420 frame
    }

    void onRawDataStatusChanged(RawDataStatus status) override {
        // Video on/off
    }
};

videoPipe->subscribe(ZoomVideoSDKResolution_720P, new VideoDelegate());

// Unsubscribe
videoPipe->unSubscribe();
```